Before letting his analysts install any add-on to their assistant, Faisal Aziz, an IT administrator, checks who made it. One of the analysts has asked for ClickHouse Best Practices, a plugin in Claude's marketplace that offers rules for ClickHouse schema design, query optimization and data ingestion. Faisal opens the listing and looks at the developer tier field, which shows Verified. The listing explains what that label means: verified plugins come from developers whose identity Anthropic has verified. So the tier tells Faisal something specific about the publisher, namely that Anthropic has confirmed who the developer is, and the page offers a Learn more link on the tier for further detail. He can record in his approval notes that the ClickHouse Best Practices plugin carries the Verified developer tier.